**Choosing a content endpoint for each attachment in a claude.ai project**

One claude.ai project can hold both uploaded files and plain-text documents, and no single Compliance API endpoint fetches the content of both. A Claude Enterprise exporter therefore has to decide, entry by entry, whether to call Download file content or Get project document content. The List project attachments response supplies the answer in each entry's `type` field: uploads are labeled `project_file` and go to the download endpoint, while text documents are labeled `project_doc` and go to the document endpoint.